Two lists need annotations when you run Claude's beta browser toolset in your own Python loop: the conversation history and each turn's tool results. The Anthropic Python SDK provides both element types in `anthropic.types.beta`, as `BetaMessageParam` for history entries and `BetaToolResultBlockParam` for results. TypeScript code finds the equivalents at `Anthropic.Beta.BetaMessageParam` and `Anthropic.Beta.BetaToolResultBlockParam`, and it adds `Anthropic.Beta.BetaToolUseBlock` for the calls it filters from a response.

```python
from anthropic.types.beta import BetaMessageParam, BetaToolResultBlockParam

messages: list[BetaMessageParam] = [{"role": "user", "content": "Open example.com"}]
results: list[BetaToolResultBlockParam] = []
```